**Reloading MCP configuration and recovering connections in Claude Code**

Applying an edit to `.mcp.json` stopped requiring a restart in Claude Code 2.1.139: Reconnect in the `/mcp` command reads the change, and a failed reconnection reports both the URL and the HTTP status. Remote MCP servers that hit transient failures get reconnect retries, which this release turned on for every user.

Stdio MCP servers gained an environment variable that hooks already had, and plugin configs may use it in commands as `${CLAUDE_PROJECT_DIR}`. Its name is:

```
CLAUDE_PROJECT_DIR
```